Three product pages on a bicycle shop's site went live with descriptions that end in the middle of a word. The shop's TypeScript job streams each description from the Claude API, appends the pieces to a string, and publishes whatever the string holds when the loop exits.

The job assumes that anything received is finished. When a Claude API stream is interrupted, the content collected so far may be incomplete, so streaming code has to handle partial responses. The `message_stop` event fires once, at the end of a complete message, which gives the job something to check:

```typescript
const stream = client.messages.stream({
  model: "claude-opus-5-6",
  max_tokens: 64000,
  messages: [{ role: "user", content: "Describe this gravel bike: ..." }],
});

let text = "";
let complete = false;

try {
  for await (const event of stream) {
    if (
      event.type === "content_block_delta" &&
      event.delta.type === "text_delta"
    ) {
      text += event.delta.text;
    }
    if (event.type === "message_stop") complete = true;
  }
} finally {
  if (!complete) console.log("Partial description, not publishing");
}
```

The shop publishes `text` only when `complete` is true and queues the rest for another attempt.